The Claude API has two prerequisites. The first is an account in the Claude Console, located at `https://platform.claude.com/`. The second is a way to authenticate requests, such as an access token or a Developer API key. Developers who want a first look before writing code can open the playground in the Claude Console at `platform.claude.com/playground`, which lets them try the API from a browser.